A workspace spend limit on Claude Models on Google Cloud (Anthropic managed) restricts how much a single workspace can spend. It's set in the Claude Console and is available for every workspace but one: the Default Workspace can't be given such a limit. As with other spend limits, at least one recipient for spend limit emails is required.